**Q: A colleague told me you can "start Claude's answer for it" so it jumps right into JSON with no intro sentence. How does that work, and can I use it on any model?**

That is assistant-message prefill, and it is accepted only on the legacy Claude Haiku 4.5 (`claude-haiku-4-5`). The Claude Cookbook "JSON mode" recipe (March 3, 2024) ends the Python messages list with a partial assistant turn that includes an opening brace:

```python
messages=[
    {
        "role": "user",
        "content": "Give me a JSON dict with names of famous athletes & their sports.",
    },
    {"role": "assistant", "content": "Here is the JSON requested:\n{"},
],
```

Claude Opus 5.5, Claude Sonnet 5.5, Claude Fable 5.1 and Claude Haiku 5.5 return a 400 for this; use structured outputs (`output_config.format`) on those. Prefill also removes Claude's chance to do chain-of-thought reasoning before the JSON begins.